**Q: I assumed the Commercial Counsel plugin would list all the pending playbook updates together and ask for a single yes or no. Is that how review-proposals works?**

No. The `review-proposals` skill in the `commercial-legal` plugin (GitHub repository anthropics/claude-for-legal) tells Claude to present the playbook update proposals one at a time. For each proposal from the playbook-monitor agent, Claude is to show the full proposal block, and the choice is wider than yes or no. The skill specifies four options: Accept, Reject, Edit and Defer. An attorney with three pending proposals could, for example, accept the first, edit the second and defer the third.